**Expecting webhooks or a GitHub repository in a Bedrock session**

A developer who plans to be notified by webhook, or to attach a GitHub repository as a resource, can't do either with the Claude Managed Agents beta on Amazon Bedrock. Webhook notifications and GitHub repository resources are both unavailable on that platform. The same holds for session outcomes, fast mode, dynamic workflows, Dreams and credential vaults, so an application built on Bedrock shouldn't depend on any of these seven.